A freshly built skill may run into a tool that the business has not connected. In Anthropic's Small Business plugin, the suggested response is "connect to my ERP", the phrase tied to the `build-connector` skill, whose job is to turn that missing system into a working source. The suggestion applies only when an unconnected tool came up. It arrives at the point where the owner already holds a named skill to trigger or schedule, and it is made by the `build-agent` skill that produced it.